**Decision guide: how to start a request in the new Claude experience**

In the new Claude experience, Claude Cowork and chat are merged, so there is no mode to select. It is rolling out in stages to Pro, Max, and Ultra plans and is available on Team and Enterprise plans where Chat and Cowork unified is turned on. A few choices remain.

**If you have a task with a deliverable,** describe it as you would to a colleague. State the outcome you want, such as "a one-page summary." Name the format, for example a slide deck, a Word document, or a message you can paste into Slack. Point to the inputs, which are the files, links, or apps Claude needs. Requests with these three parts get better results.

**If you want Research,** start it explicitly. Entering `/deep-research` does this, and so does clicking "+" below the chat input and selecting "Research."

**If you are considering an incognito chat,** first decide whether the job involves a file or code. Incognito chats continue to work, but Claude can't create files or run code inside them. A request for a spreadsheet therefore belongs in a regular conversation.

**If you are watching your plan's limits,** weigh the size of the job. Every interaction with Claude counts toward the plan's usage limits. A quick question generally consumes less than a long agentic task, one in which Claude carries out steps on its own such as web searches, code runs, or file creation.

**If you are unsure how much you have used,** open Settings > Usage to see your current usage. During the rollout, the measurement may differ slightly between accounts that have the new experience and accounts that don't.